**How long Anthropic keeps Claude for Word inputs and outputs**

*How long does stuff I send through Claude in Word stick around on the server side?*

Inputs and outputs from Claude for Word, the Claude add-in for Microsoft Word, are deleted on the backend within 30 days of being received or generated. Exceptions exist, and Anthropic lists them in its privacy article "How long do you store my organization's data?". One more detail affects timing: data is cached for a number of hours after deletion so that users can still reach the context of documents they recently closed. This backend schedule is separate from chat history, which the add-in stores locally in your browser.